A developer making a code-review bot is drawing a diagram of where the bot's data goes. In one box he has written "nothing kept after the run", a guess he hasn't checked. The bot runs on Claude Managed Agents (beta, header `managed-agents-2026-04-01`), with a saved agent configuration and a session for each review.

The label needs correcting. Zero data retention (ZDR) is the relevant data handling category on Claude Platform, and Claude Managed Agents is not eligible for it. There is a single exception: self-hosted Managed Agents under Legacy ZDR. Both parts of that condition must hold, so being self-hosted is not enough by itself.

Unless his deployment matches that exception, the diagram should mark the bot as not ZDR eligible. It should also show that sessions are stateful resources whose transcripts persist until he deletes them. These terms cover `/v1/agents`, `/v1/sessions` and `/v1/environments`.